# Decision guide: where should a Claude Agent SDK instruction live?

The Claude Agent SDK, in both TypeScript and Python, offers four ways to customize Claude's behavior: CLAUDE.md, output styles, `systemPrompt` with `append`, and a custom `systemPrompt`. They differ in where they live, how they are shared, and what they keep from the `claude_code` preset, the system prompt that the Claude Code CLI uses. Start by asking how far the instruction has to travel.

**Does it belong to one project?** Use CLAUDE.md. It is a file on the filesystem, scoped to that project, reusable within it, and version-controlled together with it. It can only add instructions, and the preset's tool guidance and built-in safety stay in place.

**Should it follow you across projects?** Use an output style. Styles are saved as files, managed through the CLI and those files, and scoped to either the user or the project. They can go under version control. A style adds instructions and, unlike CLAUDE.md, can also omit the coding instructions. Tool guidance and built-in safety are preserved.

**Is it needed only for the session your code starts?** Use `append` or a custom prompt. Both last for that session alone. They are managed in code and versioned with the code, and reusing either one means duplicating code.

| Need | Choice | Persistence |
| - | - | - |
| Rules for one repository | CLAUDE.md | Per-project file |
| A persona for many repositories | Output style | Saved as files |
| Extra instructions for this session | `append` | Session only |
| Complete control of the prompt | Custom `systemPrompt` | Session only |

Only the last row gives up the preset's tool guidance and safety instructions.